# Postmortem: the "lost memories" alert that lost nothing

**System.** A support agent on Claude Managed Agents (beta), served by `ant` CLI workers in a `self_hosted` environment. A worker is the process on our host that claims sessions and runs their tools. The sessions have one memory store attached.

**What fired.** A monitor watched `/mnt/memory/user-preferences/` and paged when the directory disappeared about a minute after a customer stopped typing.

**What the directory is.** Each attached memory store gets its own local copy at `/mnt/memory/<store>/`. The full path comes back in the `mount_path` field of the session's memory store resource (`mountPath` in Java and PHP, `MountPath` in C# and Go). The worker creates these directories on claiming a session and deletes them on finishing with it, or on a graceful stop. Only the copy goes away, while the store keeps its memories.

**Why it vanished.** Three things make a worker finish with a session: the session ends, someone stops the session's work item, or the session sits idle for the worker's idle limit. We hit the third, since the limit defaults to 60 seconds. The session itself was still open. When the customer's next message arrived, a different worker claimed it (the same one could have) and downloaded the store again.

**Why staging never showed it.** Staging uses the `cma-sandboxes` Helm chart, whose workers start with a 30-minute limit, controlled by the chart's `sandbox.idleTimeout` setting. Test conversations never paused that long.

**Actions.**

* We removed the alert, because a missing directory is normal between claims.
* We raised the CLI workers' limit with `--max-idle`. A worker built on the SDK's `EnvironmentWorker` would use `max_idle` (TypeScript: `maxIdleMs`; Go: `MaxIdle`) for the same purpose.